# Three development interfaces compared: trajectory viewer, localization demo and tool panel

Alongside its macOS agent, the computer-use-best-practices quickstart in Anthropic's claude-quickstarts repository ships three interfaces that open in a web browser, all under `dev_ui/`.

| | Trajectory viewer | Localization demo | Tool panel |
|---|---|---|---|
| Purpose | Inspect a recorded run | Make the resize/rescale pipeline concrete | Exercise tools by hand |
| Started with | Streamlit | uvicorn, port 8001 | uvicorn, port 8000 |
| Input | A run picked in the sidebar | An image and a description | A form for each tool |

```bash
python -m streamlit run dev_ui/trajectory_viewer/app.py
python -m uvicorn dev_ui.localization_demo.server:app --reload --port 8001
python -m uvicorn dev_ui.tool_panel.server:app --reload
```

The **trajectory viewer** lists every run in its sidebar, newest first. The selected run appears as a chat transcript: user messages, collapsible assistant thinking, assistant text, tool calls as code blocks, and tool results with their text output and inline screenshots. The README calls it the easiest way to inspect, after the fact, what the model actually saw and decided.

The **localization demo**, at http://127.0.0.1:8001, is a minimal starter for click-style localization, which means finding the point in an image that matches a description. A user uploads any image and describes a target, and the page displays the original and the resized image next to each other with a marker on each. The whole flow is about 100 lines in `dev_ui/localization_demo/server.py`.

The **tool panel**, at http://127.0.0.1:8000, is a single page that leaves the model out of the loop. Each tool's form is generated automatically from its `input_schema`. A countdown delay leaves time to switch focus to the target window before the action fires, and the result pane shows the returned JSON and any screenshot.